# `wheelScrollAccelerationEnabled` setting in Claude Code

`wheelScrollAccelerationEnabled` is a Claude Code setting for mouse-wheel scroll acceleration in fullscreen mode. It was added in version 2.1.174, released on June 12, 2026, and its stated purpose was to let a user disable that acceleration. Running `claude --version` shows the installed version, which tells you whether your copy of Claude Code is recent enough to include the setting.